**"Not authenticated" with `ANTHROPIC_API_KEY` set**

"Not authenticated" can appear in Claude Code even after you set `ANTHROPIC_API_KEY`. Three causes are common. First, the key was exported in a different shell, which you can check with:

```bash
echo $ANTHROPIC_API_KEY
```

Second, Claude Code has not yet been told to trust the key, because you have not approved it. Third, the key is a Console key, but your organization requires SSO login instead.